**Q: I was browsing Anthropic's claude-for-legal repo on GitHub and saw a "currency watch" file in the product-legal plugin. Is that about exchange rates?**

No. "Currency" here means how current the law is. The file, `references/currency-watch.md`, is titled "Product Legal Currency Watch" and belongs to the product-legal plugin, which handles launch review, marketing claims review, feature risk assessment and quick triage for product counsel. It lists the areas of product and consumer protection law most likely to have changed since model training. There are four: children's online safety, platform and intermediary liability, FTC §5 and dark patterns, and AI transparency and synthetic content. The file was last verified on 2026-05-10 and describes itself as current as of May 2026.